A company can earn a place on a prospect list even when no event explains why to call it now. In that case the honest entry says that no specific trigger was found and that the company is a strong fit for a cold approach. Where a real event exists, such as a building permit filing, the entry names it and cites where it came from, for example county records. A fictional trigger is never acceptable. These are the rules for the "Why now" field in lead-finder, the prospect-list skill of Anthropic's Small Business plugin.